Busy evenings bring thousands of questions to a planetarium's stargazing chatbot, yet the audit log for its encryption key shows far fewer calls from Anthropic. The developer starts writing a bug report titled "key skipped on most requests."

The gap alone is no fault. The workspace runs on Claude Platform with Enterprise Frontier Safeguards (EFS, in beta) and a customer-managed key, meaning one created in the organization's own key management service and registered with Anthropic. Once the key takes effect, its audit log shows calls from Anthropic, but not one for each request. On a workspace that already serves traffic, taking effect can need up to a day after saving.

The log is useful for checking who calls the key. Any call from outside the team should come from the identity named on the setup page for that key's service. Another caller means contacting the Anthropic account team.